Two colleagues disagree about credentials for a new Claude API project. One wants to export a key in the shell, and the other prefers a browser login through the `ant` command-line tool. Claude Platform gives them four candidates to consider, namely API keys, CLI sign-in, App Attest and Workload Identity Federation. One detail matters if they combine their two ideas: the SDK and the CLI use signed-in credentials automatically unless `ANTHROPIC_API_KEY` is set. The comparison of the four methods is found in the platform's Authentication documentation.